Someone new to Deepgram can begin in several places other than its SDKs. Blog posts are published at deepgram.com/learn, and documentation is kept at developers.deepgram.com. The GitHub organization deepgram-starters holds starter apps, while playground.deepgram.com hosts the API Playground. These four recommendations come from the README titled "Deepgram <> Claude Cookbooks", found at third_party/Deepgram in the anthropics/claude-cookbooks repository.